**Making your own function available to Claude through the Messages API**

To offer Claude a function that your application runs (a client tool), you supply three pieces of information: what the function is called, a thorough plain text explanation of its purpose, timing and behavior, and a JSON Schema object for its expected parameters. These go in the fields `name`, `description` and `input_schema`. The finished definitions are sent at the top level of the request, in the `tools` parameter. This Python SDK call passes one:

```python
import anthropic

client = anthropic.Anthropic()

weather_tool = {
    "name": "get_weather",
    "description": "Get the current weather for a location.",
    "input_schema": {
        "type": "object",
        "properties": {"location": {"type": "string", "description": "The city name."}},
        "required": ["location"],
    },
}

response = client.messages.create(
    model="claude-opus-5-6",
    max_tokens=1024,
    tools=[weather_tool],
    messages=[{"role": "user", "content": "What's the weather in Paris?"}],
)
```